# Timeline of a Meeting in the Zoom Plugin's Dashboard Example

The Zoom plugin (partner-built/zoom-plugin in anthropics/knowledge-work-plugins) includes a Node.js meeting dashboard example that keeps one record per meeting and changes it as Zoom webhook events arrive. A meeting's record passes through the following stages.

**Before tracking.** A request to `GET /api/meetings/:meetingId/status` for an unknown meeting returns 404 "Meeting not tracked".

**Tracked, with no status set.** Once a record exists, the status endpoint reports `'scheduled'` whenever the record has no status value.

**On every verified event.** The handler logs the event first, applies any state change next, and finishes with HTTP 200. Each log entry holds the event type, an ISO timestamp and the payload:

```javascript
meeting.events.push({
  type: event,
  timestamp: new Date().toISOString(),
  data: payload
});
```

**`meeting.started`.** The status becomes `'in_progress'`, and `payload.object.start_time` is saved as `actual_start_time`.

**`meeting.participant_joined`.** The object `payload.object.participant` is added to the participants list with the status `'in_meeting'`.

**`meeting.participant_left`.** The handler looks up the participant by `user_id`. If it finds a match, that participant's status becomes `'left'` and `leave_time` is recorded.

**`meeting.ended`.** The status becomes `'ended'`. The handler saves `payload.object.end_time` as `end_time` and `payload.object.duration`, a figure in minutes, as `actual_duration`.

**At any point after tracking begins.** The status endpoint summarizes the record with `id`, `topic`, `status`, `participants_in_meeting`, `total_participants`, `events_count` and `last_event`. The value of `events_count` is the length of the `events` array, and `last_event` is the type of its final entry.